**Q: I want to read through the code of the claude-quickstarts Autonomous Coding Agent Demo before running it. Which file does what?**

Everything is in the `autonomous-coding` folder of Anthropic's repository. Start with `autonomous_agent_demo.py`, the main entry point. `agent.py` contains the agent session logic, and `client.py` holds the Claude SDK client configuration. `security.py` has the bash command allowlist and validation. Two files provide utilities: `progress.py` for progress tracking and `prompts.py` for prompt loading. `requirements.txt` lists the Python dependencies.

The `prompts/` folder has three files. `app_spec.txt` is the application specification, `initializer_prompt.md` is the prompt for the first session, and `coding_prompt.md` is the prompt for continuation sessions.